The on-call engineer for a ski resort's guest concierge wants to start with the bug that generated the longest log thread: history gets trimmed around turn 30 in about a tenth of chats. A duller bug re-renders the system prompt with lift conditions, altering every chat at turn 2.

The concierge runs on Claude Opus 5.5 via the Claude API, so preserved thinking applies. One edit to earlier content invalidates every `thinking` block after it, and that reasoning is either dropped (`drop_block`) or the request fails (`error`). Fixes are therefore ordered by turns of reasoning lost. A conversation that breaks early loses more blocks than one that breaks late, and the prompt bug is both earlier and universal. It goes first. The trimming bug, reaching a tenth of conversations at turn 30, waits its turn.